**Letting members use shared artifacts without making their own**

An Enterprise admin may want some Claude members to open shared artifacts, leave comments, and change the data in them, while stopping those members from creating, editing, publishing, or sharing artifacts themselves. Leaving the Artifacts capability off in all of those members' custom roles produces this result, and their reach into shared artifacts tops out at Contributor access. Granting Artifacts adds the ability to build and publish artifacts from Claude Code and Cowork and to share them inside the organization. Custom roles apply only to members whose role is "Custom."